A product designer sketching a remote coaching app asks her developer, "Can the button that turns captions on disappear once they're running?"

It can, and the Zoom plugin's React `LiveTranscription` example in anthropics/knowledge-work-plugins works that way for the Zoom Video SDK for Web. It renders an "Enable Captions" button only while its `isEnabled` state is false. Clicking the button awaits `startLiveTranscription()` on the transcription client. The click handler does not change the state itself. Instead, the `caption-enable` event delivers a boolean, and a listener writes it into `isEnabled`.

```typescript
const startTranscription = async () => {
  await transcriptionClient.startLiveTranscription();
};

const handleEnable = (enabled: boolean) => {
  setIsEnabled(enabled);
};
client.on('caption-enable', handleEnable);

{!isEnabled && (
  <button onClick={startTranscription}>Enable Captions</button>
)}
```

If the event later reports `false`, the button shows again.